Claude Team and Enterprise plans support only work or school accounts in the Microsoft 365 connector, which gives Claude access to SharePoint, OneDrive, Outlook, and Teams. If you have a work or school account, sign-in fails, and you weren't asked which account to connect, confirm that you're signing in with that work or school account. A personal Microsoft account, such as an Outlook.com account, isn't supported on those two plans.